**I'm sorting Anthropic's roles by how destructive they are. Of ingest, read, maintenance, media-erasure and verify in our EFS bucket stack, which can destroy a version outright?**

Two of those five. In the Enterprise Frontier Safeguards (EFS) CloudFormation template for a customer-held Amazon S3 bucket, `s3:DeleteObjectVersion`, the permanent delete, is granted to:

- media-erasure, under `media/` and `safeguards-data/media/`
- verify, under `verify/` and `safeguards-data/verify/`

Maintenance ranks below them. It holds `s3:DeleteObject`, which is a soft delete, and it never removes an object version. Ingest and read come last, since neither has a delete action of any kind. The stack has seven roles in total, and this ranking covers only the five you named.